**Q: I'm new to the Claude API and confused by two knobs. One is for thinking and one is for effort. Which do I turn to make responses cheaper, and which to make Claude reason more?**

Reach for effort in both cases. The `thinking` field sets whether Claude thinks in thinking blocks. Effort, set at `output_config.effort`, controls how much work goes into the whole response.

To cut cost or latency, lower effort. That scales down everything in the response, thinking included. To get more frequent or deeper thinking, raise effort first, then steer thinking from your prompt.

This fragment lets Claude Opus 5.5 decide whether and how much to think while keeping overall work low:

```json
{
  "model": "claude-opus-5-5",
  "thinking": {"type": "adaptive"},
  "output_config": {"effort": "low"}
}
```